The `/reload-plugins` summary in Claude Code, printed after pending plugin changes are applied, includes a skills count and an agents count that are measured differently. The skills number takes in every skill a plugin provides, which means its `commands/` entries as well as its `SKILL.md` skills. The agents number is the total of agents loaded in the session, so agents that come from outside any plugin are part of it.